`client.files.download` is the Python SDK method that fetches a Claude Managed Agents (beta) deliverable by file ID, and it sits outside the `beta` namespace. The IDs come from `client.beta.files.list`, which does use the `beta` namespace and passes the `managed-agents-2026-04-01` header that `scope_id` filtering requires. The code below prints every file's ID and name, then downloads the first file only when `files.data` is non-empty and saves it with `write_to_file`.

```python
files = client.beta.files.list(scope_id=session.id, betas=["managed-agents-2026-04-01"])
for file in files:
    print(file.id, file.filename)

if files.data:
    content = client.files.download(files.data[0].id)
    content.write_to_file("/tmp/output.txt")
```